**How to fill in the progression rows of a k12-check-for-understanding meta block**

The `k12-check-for-understanding` skill, in Anthropic's k12-teacher-skills repository on GitHub, builds a short formative math check and a teacher guide that routes each student response to a next step. A meta block of labelled rows describes the check. These steps follow the instructions that the skill's `references/math.md` gives Claude for the two rows linking the check to other standards.

1. Place the rows correctly. The block has six rows, and the order is set: `Standard`, `Grade`, `Rigor`, `Learning goal`, `Prerequisite standards`, `Leads to`. The progression rows are therefore fifth and sixth. Use the templates in `references/output.md`.

2. Look backward first. For `Prerequisite standards`, choose the 1–3 most relevant backward-progression standards and write each one as its code plus a short gist.

3. Compare those codes with the teacher guide. A prerequisite gap means that prior-grade content is not yet secure, and the guide sends such a response to a named prior standard code. The codes in the `Prerequisite standards` row must be the same ones the guide uses for that routing.

4. Look forward next. For `Leads to`, choose the 1–2 most relevant forward-progression standards and give them by code.

5. Apply the copyright rule before finishing. Retrieved problem text, contexts and teacher notes are never to be reproduced verbatim, and the curriculum, publisher or research source is never to be named.